An engineer at a design agency wants Claude to work with the team's project tracker, file storage and client database. So far he has written a tool definition by hand for every action and runs the code behind each one himself. Every new service adds another batch of tools to write and keep alive.

The Model Context Protocol (MCP) fits this situation. MCP connects Claude to outside services and data without the developer having to define and run every tool themselves, which is exactly the burden he is carrying. To learn how it works in practice, he can take the Claude Academy course Introduction to Model Context Protocol, where learners build MCP servers and clients using the Python SDK.